**Memory tool files keep growing. How do I limit them?**

Put the limits in your own code. Claude's memory tool is client-side, so your application executes every file operation that Claude requests under `/memories`, and storage safeguards are your responsibility.

Start with the files themselves: track the size of each memory file and set a ceiling on how large one can grow.

Then think about reads. `view` is the memory tool command that Claude uses to look at what it has stored. Consider capping the number of characters that `view` returns. A capped result doesn't put the remainder out of reach, because you can let Claude page through the rest of the file with `view_range`.